**Draft review, please: my facilities-desk prompt for Claude has a role sentence and our articles pasted below it. What else could go in?**

You have two of the five parts that Anthropic's IT support prompt for Claude combines. That prompt uses retrieval grounding, which ties answers to a fixed set of knowledge base entries. Its order is:

1. A role tied to the knowledge base: "You're our IT Support AI that draws on knowledge base data."
2. The entries, wrapped in a `<kb>` block.
3. A rule: "When helping users, always check the knowledge base first."
4. A required response format, there a `<response>` containing `<kb_entry>` and `<answer>`.
5. A request that Claude write some test questions for itself and answer them from the entries.

Wrap your articles in `<kb>` tags, then add parts three through five beneath them.